**Q: I created a Claude API federation rule for one workspace and now need a second. New rule? And which field in the response tells me where it's enabled?**

You don't need a new rule. After creating it for one `workspace_id` with the beta endpoint `POST /v1/organizations/federation_rules`, you can enable more workspaces through the `/federation_rules/{federation_rule_id}/workspaces` sub-resource.

In the returned rule, prefer `workspace_ids`, the array of tagged IDs for the workspaces where the rule is enabled. The singular `workspace_id` in the response is a legacy single-workspace binding. Be aware that `workspace_ids` may be empty for older rules that carry only that legacy binding, and that it is ignored at exchange time when `applies_to_all_workspaces` is true.